**Why a response can hold a `wait` call and no readable text**

Picture a lint job that has ended while a test job keeps running, both as async tool calls on the Claude API. Claude summarizes the lint outcome and then calls `wait` for the tests. The application looks for a `text` block and may find none. Because the summary came before a tool call, some Claude models can deliver it as a `thinking` block, and with `thinking.display` at its default on those models that block has nothing in it.